A scripted Helm install of a Claude Enterprise MCP tunnel can end up deploying a chart other than the verified one. This happens when the part of the reference after `@` is blank, since Helm then takes whatever chart the registry is serving. Write the script so that it halts before `helm install` whenever it has no value for the chart digest, the last piece of this reference:

```text
oci://us-docker.pkg.dev/anthropic-public-registry/charts/tunnel:<chart-version>@<chart-digest>
```